An antiques auction house shortened its lookup function's label years of habit style, to `ant__appraise`, and that tool is still stored on its cataloguing agent. Now new sessions fail with a 400, and an attempt to change an unrelated setting fails too.

Claude Managed Agents doesn't allow a custom tool (a tool your application executes) to have a name that starts with `ant__`. For an agent that already stores one, a new session that would run with that tool is refused with a 400, and the only update the agent accepts is one that sends `tools` without it.

The fix is an update with a `tools` array that drops `ant__appraise`, with the function under a permitted name such as `appraise_lot` if it's still needed. Updates replace `tools`, so every other tool must be sent again. Include each custom tool's `permission_policy`, or it silently resets to the default.